A headers helper script, the `headersHelper` executable that prints HTTP headers for an MCP server in Claude Desktop on 3P, can be started with no arguments even though the administrator configured some. The script should check for each argument it needs and stop with a failure if one is absent:

```sh
#!/bin/sh
[ "$#" -ge 1 ] || exit 1
echo '{"X-Tenant": "example"}'
```

The empty call happens on versions of the app that do not recognize the `managedMcpServers` setting `headersHelperArgs`.